**`active_config` and `ANTHROPIC_PROFILE` in the PHP SDK**

The `active_config` file names the active profile on disk, the last place the PHP SDK's `Anthropic\Client` looks for a Claude API credential when none is passed. In the release for API version `2026-10-21`, the active profile is otherwise `default`; earlier versions used no profile when there was no `active_config` file. `ANTHROPIC_PROFILE` is also handled more strictly. A missing or invalid profile named there used to be skipped, and now causes an exception.

```php
// With ANTHROPIC_PROFILE naming a missing or invalid profile,
// this throws Anthropic\Core\Exceptions\AnthropicException
$client = new Client();
```